An agent at an airline's support desk is moving to different duties, and Lucas, his team lead, wants to see which lines of work the agent is attached to, take him out of some, and clear out his recorded calls. The Zoom Contact Center API covers this with per-user queue and recording operations, all listed in the endpoint inventory of the Zoom plugin in Anthropic's knowledge-work-plugins repository.

```
GET    /contact_center/users/{userId}/queues             listUserQueues
PATCH  /contact_center/users/{userId}/opt_in_out_queues  BatchOptInOrOutUserQueues
GET    /contact_center/users/{userId}/recordings         listUserRecordings
DELETE /contact_center/users/{userId}/recordings         deleteUserRecordings
```

GET on the `queues` path shows the user's queues. Changing participation uses a different path, `opt_in_out_queues`, where PATCH opts the user in or out of queues as a batch. Recordings share one path, on which GET lists a user's recordings and DELETE deletes them.